# Lesson: building a lean coding agent on Claude Sonnet 5.5, step by step

The goal is an agent on the Claude API that thinks modestly, finishes its tickets and leaves nothing extra behind.

**1. Reduce thinking with the right control.** Lower the effort level, the main setting for how much Claude Sonnet 5.5 thinks. A system prompt line asking for less thinking is unreliable. Know the price: `low` can skip verifying a change, and both `low` and `medium` raise the chance that the model halts partway through a long task.

**2. Leave room for output.** Set `max_tokens` to 128,000, the ceiling for Claude Sonnet 5.5, and stream the response. Thinking draws on that limit even when its content isn't sent back to you, so a number chosen for a request without thinking can truncate the reply.

**3. Handle early stops.** You may see the model pause to confirm a plan, ask something it could work out itself, or ask whether to go on after one part of a multipart task. Try a higher level first. If effort must stay put, add both paragraphs:

```text
Keep working until everything the user asked for is done, and only stop to ask when you can't go on without the user or before a risky step.

When the work the user asked for is done and checked, stop and report. Don't add features, tests, files, docs, or refactors that weren't asked for. If you think one would help, mention it at the end instead of doing it.
```

Expect longer, costlier sessions at `low` and `medium`, because more work gets carried through. Your own rules on risky or irreversible actions stay in the system prompt; this text is no substitute for them.

**4. Reuse the second paragraph alone.** When the only complaint is unrequested additions, add just that paragraph. At `xhigh` and `max` it cuts those additions and makes changes smaller overall.